**3–5k tokens before the conversation begins**

Thirty MCP tools with rich schemas can consume 3–5k tokens of Claude's context window ahead of any conversation. The expense also recurs, because each schema costs tokens on every turn. That cost, and not any hard limit in the protocol, is the reason given for keeping a server's tool count down. The estimate and the reasoning come from the tool-design reference of the `build-mcp-server` skill, one of three skills in the `mcp-server-dev` plugin.